Dmitri owns a café with deep green and copper decor. He wants a generative wall piece to match, but he heard the tool insists on its maker's house style and fears the picture will be stuck in someone else's palette.

The algorithmic-art skill in the anthropics/skills repository does tell Claude to keep Anthropic branding, but its requirement reads: "Keep Anthropic branding (UI styling, not art colors)". The branding covers the interface of the HTML artifact, meaning the UI colors, fonts and gradients that come from the template `templates/viewer.html`. It does not govern the colors drawn on the canvas.

For the artwork itself, the skill asks for thoughtful palettes rather than random RGB values. Dmitri's sidebar and header would carry Anthropic's styling, while the branding rule leaves the piece free to use green and copper.